**Q: My router enables thinking only for hard questions within the same chat. Newer Claude models keep thinking blocks around, so caching should be fine, right?**

Those are two different things. Preserving earlier thinking blocks is model-specific, but toggling thinking on or off between Claude API requests invalidates the messages cache on all models, including ones that preserve blocks, such as Claude Opus 5.6.

Varying the top-level `output_config.effort` is no escape, because it behaves the same as changing thinking parameters. On models that render the thinking configuration ahead of tools and system, those two caches are invalidated as well.

Pin thinking and effort per route instead of varying them per request. On supported models, a system message carrying `output_config`, behind `mid-conversation-output-config-2026-07-01`, changes effort while preserving the cache.